# Worked Example: Scopes for a Zoom Commerce Quoting Tool

Suppose a Zoom partner builds a tool that looks up products, prepares a subscription quote, attaches a PDF and submits the quote. The granular scopes reference in the oauth skill of the Zoom plugin (anthropics/knowledge-work-plugins) maps each Zoom Commerce endpoint to its OAuth scope, so the tool's scope list can be built step by step.

**Step 1: look up products and prices.** The tool gets the Zoom Product Catalog for the partner, fetches the pricebook as a downloadable file, and reads the details of a product or offer. One scope serves all three calls: `zoom_commerce:read:product_catalog:admin`.

**Step 2: draft the quote.** Creating a subscription quote falls under `zoom_commerce:write:quote:admin`. Updating it uses the same scope, and so does previewing delta quote metrics and subscriptions in a quote. The preview is listed with the write scope, not the read scope.

**Step 3: attach a document.** The Platform endpoint that uploads an attachment PDF file for a quote or deal registration is paired with `zoom_commerce:write:file:admin`. To show details of all files associated with the quote, or to download one of them, the tool adds `zoom_commerce:read:file:admin`.

**Step 4: submit.** Submitting the subscription quote for provisioning adds nothing new, because it is another `zoom_commerce:write:quote:admin` endpoint.

**Step 5: review.** Fetching quote details by quote reference ID, or all quotes for the partner, uses `zoom_commerce:read:quote:admin`.

The five steps produce five scopes:

```
zoom_commerce:read:product_catalog:admin
zoom_commerce:write:quote:admin
zoom_commerce:read:quote:admin
zoom_commerce:write:file:admin
zoom_commerce:read:file:admin
```